Users of a coding helper for web developers often ask about library releases from late summer 2026. The maintainer assumed that the priciest Claude model would also know the most recent material and picked Claude Fable 5.2.

The figure to compare is the reliable knowledge cutoff, the date through which a model's knowledge is most extensive and reliable. Claude Opus 5.6 and Claude Sonnet 5.6 have an October 2026 cutoff. Claude Fable 5.2 and Claude Haiku 5.5 have a June 2026 cutoff, four months earlier. For Claude Opus 5.6, the training data cutoff is October 2026 as well.

Late summer 2026 falls after the cutoff of Fable 5.2 and Haiku 5.5 but before that of Opus 5.6 and Sonnet 5.6, so the maintainer should try one of the latter two.